The file frame in Inference hooks (Claude Enterprise only; file checks are in beta) asks an AI security server for a verdict on an upload. Unlike a prompt frame, it has a `file` object and contains neither `messages` nor `model`. Its `session_id` is the conversation identifier the app sent, or `null` where there is no session. That value doesn't prove the conversation exists or belongs to the uploading member, so no rule should be based on it.